`/regulatory-legal:policy-redraft`, a skill in Anthropic's claude-for-legal repository, fixes how its policy redlines are marked up. Struck text is written as `~~struck text~~`, and inserted text appears in bold, as in **inserted text**. Each change carries an inline comment explaining why it was made: the rule, the citation and the gap being closed. The skill's own example of such a comment is:

`[Change: added biometric identifiers to the PII definition per COPPA 2025 amendments, 16 CFR 312.2 (effective Apr 22 2026) [verify]]`